Two versions of a horoscope-writing service run side by side. The older one calls a Claude model released before the 4.6 generation and begins each reply with "Dear Aries," for Claude to carry on. The newer one sends the same request to Claude Sonnet 5.6 and fails. The developer wonders whether the old deployment is broken too.

It isn't. The technique is called prefill, meaning a partial assistant message that Claude continues from, and models earlier than Claude 4.6 still accept it. Starting with Claude 4.6 models and Claude Mythos Preview, prefill on the last assistant turn is unsupported and returns a 400 error.

Little is lost, since model intelligence and instruction following have advanced enough that most uses of prefill no longer need it. On Claude Sonnet 5.6, the developer removes the fragment and asks in the prompt for each horoscope to open with the sign's greeting.